**Terminal plugin sync and changes made mid-session**

Terminal plugin sync is how Claude Code (v2.1.273 or later) brings the plugins turned on for your claude.ai account into terminal sessions, and it runs once each time Claude Code starts. If you turn a plugin on or off for your claude.ai account while a terminal session is already running, Claude Code downloads or removes that plugin the next time you start it.